**Q: I'm new to quoting with the Claude for Manufacturing plugin. We haven't given it any of our shop's machining data. How does it come up with hours from a drawing?**

When plant machining data is missing, the `quote-build` and `rfq-to-quote` skills derive hours from the drawing using library defaults. Those hours are ranked as first-principles and carry the label "library defaults, not plant data", so a reader can tell they did not come from the shop's own figures.

An assumed setup or tool-change figure is also used. That assumption is named in every variance it drives. This follows the general rule in the plugin's config profile that a skill missing a config item states the limit and does not guess.